**Q: I inherited Claude 3-era API code whose messages list ends with an assistant message instead of a user one. What was that for?**

That was a technique for steering Claude's reply. As described in the Claude Cookbook RAG guide of July 2, 2024, written for older Claude 3 models, a developer could influence Claude's response by placing content in the last position of the messages list with the `"assistant"` role. Both parts were essential: the content had to come last, and its role had to be `"assistant"`. Simulating a conversation with user and assistant messages in general is a different thing. In the guide's evaluation, the Claude 3.5 Sonnet judge failed an answer that described only simulated conversations and left out the position and role.